**Fresh install, nothing stored, and Claude's very first memory tool call is `view` on `/memories`. My handler throws "not found". Correct?**

No, an initial `view` of `/memories` on an empty store shouldn't be treated as an error. The reference to follow is `BetaLocalFilesystemMemoryTool`, the local-filesystem implementation in the Python and TypeScript SDKs. It creates the memory root before Claude makes its first call, then answers with the usual list header and exactly one size-and-path line describing the empty directory:

```text
Here're the files and directories up to 2 levels deep in /memories, excluding hidden items and node_modules:
{size}\t/memories
```

The `\t` marks a tab character. A custom handler can return the same two lines.